Seeing who collaborates on a clip in Zoom Clips requires `clips:read:list_collaborator`, and removing one of those collaborators requires `clips:delete:collaborators`. For comments, listing them maps to `clips:read:list_comments` and deleting one maps to `clips:delete:comment`. Each of these four operations can also be authorized with the matching `:admin` scope, such as `clips:read:list_comments:admin`. These mappings are recorded in the Zoom plugin's granular OAuth scopes reference, the file `granular-scopes.md` in Anthropic's knowledge-work-plugins repository.